A general counsel worries less about the cases she is actively working than about court filings that land while her attention is elsewhere.

Anthropic's `litigation-legal` plugin, in the claude-for-legal repository, separates two kinds of tool. Interactive commands run when invoked, for times when counsel is working a matter. Scheduled agents run on a schedule, for what moves when nobody is looking.

The `docket-watcher` agent belongs to the second kind and has a default weekly cadence. It watches court dockets for matters in the active portfolio, pulls new filings, computes candidate deadlines, and cross-references each matter's history and deliverables.

Scheduling has a condition. The plugin's README says scheduled-tasks features require an MCP server configured in the user's environment, and that no automatic scheduling is shipped. It suggests a recurring calendar reminder to invoke weekly commands.